Closing a single footbridge means changing two lines in a hiking club's very long trail guide. The club's update agent, now on Claude Fable 5.1, often writes the entire guide out again to do it, and the volunteer waits longer than she did on Claude Fable 5.

Claude Fable 5.1 is more likely than Claude Fable 5 to rewrite a whole text file where a targeted edit would do. The file usually ends up the same, so the cost is in output tokens and time. The exceptions are short files and changes that touch most of the file.

Append this instruction to the system prompt or to the first user message:

```text
The number of tokens used to edit files is best minimized, all else being equal. Therefore, when it will not affect the end result, try to surgically edit a file rather than rewrite the entire thing.
```

With it in place, Claude Fable 5.1 behaves like Claude Fable 5 on small and medium changes.